Extra turns that reach no one were the target of an improvement in Claude Code 2.1.285. Rather than continuing after its caller has received the report, the run finishes at the moment of that hand-off. This change applies to subagents working in auto mode.